A row can stay partly usable in the claude-for-manufacturing plugin even when a piece of its context is missing. The consolidated dataset contract describes two such cases, both classed as degrading. In one, a quantity is shown by itself and left out of any aggregation, with the reason stated, because its unit of measure in `uom` is absent. In the other, a row contributes to counts yet is excluded from correlation, because no time zone can be determined for its `as_of` timestamp.